An electrician, Sam, thinks his ad draft sounds flat and wonders whether a line like "satisfaction guaranteed" would help, although he has never offered such a guarantee.

The Change Playbook of the ad-manager skill in Anthropic's small-business plugin requires three checks before publishing an ad, every time:

1. The destination link works and goes where the ad promises. A broken link burns the whole budget on nothing.
2. Every claim in the copy is true, including prices, guarantees, response times and licenses. The owner is legally responsible for what the ad says.
3. The copy contains no claim the owner did not make. Claude is told never to invent a guarantee, a discount or a credential to make the copy stronger.

A guarantee Sam does not offer would fail the second check, and under the third Claude may not add one on its own to liven up his text.